**Getting agent output to people who can act on it**

Risk re-scores need to reach someone who can accept them, and flagged vendor terms need to reach someone who negotiates them. Anthropic Deputy CISO Jason Clinton ties this to a principle from running compliance agents: only humans with the proper authority can deliberately accept risk, so their accountability is built into the workflow. In "Zero risk isn't the job: a CISO's guide to agentic AI," he says this routing happens when a live risk register and an executive risk council back a standard such as ISO 42001. Organizations already holding ISO 27001, he notes, can often add it incrementally with their existing auditor.